# Exercises: thread events in multiagent sessions

These problems cover Claude Managed Agents (beta). In a multiagent session, several agents work in separate threads and message one another. The primary thread belongs to the agent that the session runs.

**1.** A Go handler receives `session.thread_created`, and `WorkflowRunID` is `""`. What kind of thread is it?

*Answer:* It is not a workflow run's thread. The field `workflow_run_id` holds the run's ID only for such a thread and is otherwise `null`. Go shows that as `""`, Python as `None`, Ruby as `nil`, and Java as `Optional.empty()`.

**2.** The primary stream carries `agent.thread_message_received`. Who wrote to whom?

*Answer:* Another agent sent a report or question to the session's agent. The direction is read from the thread whose stream carries the event. The counterpart, `agent.thread_message_sent`, on the primary thread means that the session's agent passed a task or follow-up to another agent.

**3.** A session that is not multiagent emits `session.thread_status_running`. Is this a fault?

*Answer:* No. Every session emits it for its primary thread. Multiagent sessions also cross-post child-thread transitions to the primary stream.

**4.** Tell `session.thread_status_idle` apart from `session.thread_status_rescheduled`.

*Answer:* Idle means that the thread finished its turn and awaits input, and the event includes a `stop_reason`. Rescheduled means that a transient error occurred and the thread is retrying automatically.

**5.** An advisor thread emits `session.thread_status_terminated`. Must an error have occurred?

*Answer:* No. Advisor threads terminate when their consultation ends. Archiving and unrecoverable errors are other causes, and the server itself archives a workflow run's threads. A terminated thread accepts no further input.